A wholesaler of coffee equipment is tidying up at year end. A dozen products need their details changed, two suppliers are no longer used, and a new café has become a buyer. Editing every entry by hand in the accounting software would take the afternoon.

The Zoho Books plugin for Claude has a feature for this, which its Claude marketplace listing calls "Keep records up to date". Once Zoho Books is connected to Claude, a user can add, update, or delete four kinds of record: customers, vendors, items, and taxes. The listing says that this includes changes across many records in one request. The wholesaler could therefore ask in the chat to update the dozen items together, delete the two vendors, and add the café as a customer.